**Image source type and `"oversized_image": "error"`**

`"oversized_image": "error"` in an image block's `transformations` field makes the Claude API reject an image it would otherwise resize, and the details depend on how the image is supplied. An embedded base64 image is identified in the error by position, for example `messages.0.content.0`, and the Token counting endpoint can test it in advance. An image given by URL or file ID is examined only during the Messages call, after its bytes are fetched. Its error has the same text minus the position, so the failing image isn't identified.